Three AWS credential values appear in Anthropic's curl example for listing Managed Agents sessions on Claude Platform on AWS (List Sessions, `GET /v1/sessions`, in beta on the Claude API). The access key ID and the secret access key go to curl's `--user` option. The third value, the AWS session token, travels separately in a request header:

```bash
--user "$AWS_ACCESS_KEY_ID:$AWS_SECRET_ACCESS_KEY" \
-H "x-amz-security-token: $AWS_SESSION_TOKEN"
```

That header is named `x-amz-security-token`.